While wiring a meal-kit subscription chatbot to Claude on Amazon Bedrock, a developer wrote middleware that stamps a customer's profile identifier onto the HTTP headers of each outgoing call. A teammate reviewing the change asks whether the header is the right place.

It isn't. User profiles are supported on the `bedrock-runtime` endpoint, but the user profile ID travels in the request body, not in a header. The middleware should add the ID to the body instead.

A second condition concerns the model. User profiles work on this endpoint only with Claude models that accept a user profile ID. If the chatbot routes traffic across several models, the developer needs to check each one and include the ID only for those that accept it.